The developer of a language-tutoring web app gives each school its own subdomain and hopes to register one pattern for the page where administrators land after approving a Claude connection. On her laptop, the dev server also picks a different port on every start.

Claude Platform OAuth, a beta service, treats these two cases differently. The `redirect_uri`, the address that `auth.claude.com` sends the browser back to, must exactly match a URI registered on the app. Wildcard matching and prefix matching don't exist, and an app can register up to 10 redirect URIs. A subdomain pattern won't work, so one shared callback address, registered in full, suits many schools better.

The shifting port is covered by the only exception. A local-development URI registered with an asterisk as the port matches any port:

```text
http://localhost:*/callback
```